**Q: Getting a company card approved takes weeks here. Can we start prototyping an agent on Claude Platform with just our Team subscription?**

Yes. Claude Max, Ultra, and Team plans include monthly credits for the Claude API, and using them doesn't require adding a payment method to Claude Platform. What you do need is to link a Claude Console organization to your plan. Once it's linked, credits arrive in that organization each billing cycle (monthly for annual plans), and you can spend them to build and run your own applications and agents. The plan has to be active and in good standing, and new subscribers can claim after 7 days on it.